An AI agent at Anthropic gains a wider scope one task type at a time, after repeated successes, and teams keep track of where each agent has earned autonomy. The process starts with manual review, in which people check quality, give feedback and draw up verification checklists for tasks. Agents are also instructed to have a "verifier" agent check their output, and they are asked to look back over their own misses. Anthropic sets out these trust-building practices in "Building effective human-agent teams," its article of June 24, 2026.